The `financial-statements` skill in Anthropic's finance plugin (knowledge-work-plugins repository) has a balance sheet reference format with six current liability lines and four non-current ones. Deferred revenue, long-term debt and operating lease liabilities each appear in both groups, with the current portion shown under current liabilities:

```
Current Liabilities
  Accounts payable
  Accrued liabilities
  Deferred revenue, current portion
  Current portion of long-term debt
  Operating lease liabilities, current portion
  Other current liabilities
Total Current Liabilities

Non-Current Liabilities
  Long-term debt
  Deferred revenue, non-current
  Operating lease liabilities, non-current
  Other non-current liabilities
Total Non-Current Liabilities

Total Liabilities
```